**Questions from agent authors whose save was refused**

These answers cover self-hosted Claude Managed Agents servers where `inference.provider` is `anthropic` (the Claude API) or `bedrock` (Amazon Bedrock), and an agent names a model newer than the server's release.

*I got `model is not supported`. What is the server telling me?*
It has not found the model that your agent names. On these two providers, the failure surfaces at the moment you save the agent.

*Our server runs on Bedrock. What should the operator look at?*
Two things. One possibility is that the server cannot read Bedrock's model list, in which case the list permissions and the `inference.list_models` setting need checking. The other is that Bedrock lists the model under a different ID, which is solved by mapping the model ID.

*How could a listed model still go unfound?*
The server is configured with a `model_id_prefix`. If the model has no Bedrock inference profile with an ID beginning with that prefix, the server may not find it, and the save fails with the same message. Mapping the model ID resolves this case.

*We use `anthropic`. Can the list be unreadable there too?*
Yes. When `ANTHROPIC_BASE_URL` points at a gateway, that gateway might not serve the model list. The operator can add a model entry, a per-model entry in the server's settings, so that the model is usable with no list. That entry should set `effort_default`, or the model can inherit an earlier model's default effort level.

*Is the fix immediate?*
The operator has to restart the servers after changing a setting.